**I ran five sample tickets through my Claude routing prompt by hand and all five landed correctly. Good enough to launch?**

Five hand-checked tickets are thin evidence. It is hard to know how well a ticket routing prompt works until you deploy it in a test production setting and run evaluations, and prompts often need testing and optimization before they are production ready.

Wrap the Claude API call in a function, run it over test cases you have developed, and compare the results with success criteria and thresholds that you established in advance. Anthropic's ticket routing guide offers example thresholds: 95 percent accuracy out of 100 tests, and a 50 percent average reduction in cost per classification from your current routing method across 100 tests. Results against thresholds like these tell you whether the prompt is ready or needs changes.